Priya leads a small backend team that is about to let an AI assistant answer questions and write code on its pull requests. She wants a short checklist to hand to everyone before the rollout.

The team is adopting the Claude Code GitHub Action (anthropics/claude-code-action), which runs Claude Code on GitHub PRs and issues. Its FAQ lists six best practices, and Priya can copy them into her checklist:

1. Always specify permissions explicitly in the workflow file.
2. Use GitHub Secrets for API keys, and never hardcode them.
3. Be specific with tool permissions, enabling only what is necessary via `claude_args`.
4. Test in a separate branch before using the action on important PRs.
5. Monitor Claude's token usage to avoid hitting API limits.
6. Review Claude's changes carefully before merging.

The first three concern how the workflow file is written, and the last three concern testing, monitoring and review.